Reviewing a pull request for a real-estate listings agent in Go, a senior engineer notices that three neighbouring settings are written in two different styles. The agent drops old tool results from its conversation with Claude, and she asks the author to make the three lines consistent.

The difference is correct. The code uses `BetaClearToolUses20250919EditParam`, the Anthropic Go SDK's edit for clearing old tool results, part of beta context editing on the Claude API (`context-management-2025-06-27`). `Keep` and `ClearAtLeast` are plain structs, `anthropic.BetaToolUsesKeepParam` and `anthropic.BetaInputTokensClearAtLeastParam`, so `Value` is set directly. `Trigger` is a union, `anthropic.BetaClearToolUses20250919EditTriggerUnionParam`, so its value is nested under a variant field such as `OfInputTokens`.

```go
Trigger:      anthropic.BetaClearToolUses20250919EditTriggerUnionParam{OfInputTokens: &anthropic.BetaInputTokensTriggerParam{Value: 30000}},
Keep:         anthropic.BetaToolUsesKeepParam{Value: 3},
ClearAtLeast: anthropic.BetaInputTokensClearAtLeastParam{Value: 5000},
```

Only the `Trigger` line wraps a pointer inside an outer struct.